**Checking where the commands actually executed**

Before handing a database-backup helper to her colleagues, a sysadmin wants evidence that its shell commands run on her machine and not in Anthropic's cloud sandboxes. Her first idea was to watch process lists and hope to catch something.

A simpler test works with Claude Managed Agents self-hosted sandboxes (beta). Send the session this task: `Write the output of "uname -a" to hello.txt in your working directory.` Then read the file on the worker host. With the `ant` worker started using `--workdir /workspace` on Linux:

```bash
cat /workspace/hello.txt
```

On macOS, where the worker was started with `--workdir ~/workspace`:

```bash
cat ~/workspace/hello.txt
```

The contents describe her own host's kernel. That shows the agent's tool calls were executed by her worker, while Claude itself ran on Anthropic's side.